A game studio's lead programmer, Tomasz, has one afternoon to improve how his team works with Claude Code. He worries that asking for suggestions will bury him in dozens of options, and he wants a list short enough to discuss in a single meeting.

The Claude Code Setup plugin, from the anthropics/claude-plugins-official repository, limits its output. Its skill has Claude scan the codebase and recommend the top 1-2 automations in each category. There are five categories:

- MCP servers, which are external integrations
- skills, which are packaged expertise
- hooks, which are automatic actions
- subagents, which are specialized reviewers
- slash commands, which are quick workflows

Tomasz therefore gets one or two picks for each kind of automation, chosen after a scan of his studio's code. A request such as "help me set up Claude Code" starts it.